**README and `SECURITY.md` in a Claude Security scan**

Your repository's README and `SECURITY.md` are inputs to a vulnerability scan run by the Claude Security plugin for Claude Code. The scan weighs what these two files say on two subjects: which users are trusted, and what behavior is intended. Because their statements count in the scan, keep both files up to date as your system changes.